Every quarter, a finance analyst builds a bar chart of regional revenue, and every quarter it sits still on the screen while he talks. He wants the bars, the headline text, and the company's logo image to move in sequence, using the material he already has.

Claude Motion does this job. It turns a user's own charts, text, shapes, and images into animations, so his existing chart and logo are the kind of input it works with. In Anthropic's Claude changelog, Claude Motion is filed under the product Claude and the feature Artifacts, for Enterprise and Team account types. The feature is generally available on Team and Enterprise plans, having left beta. Claude writes each animation as code, and the analyst can then edit words, numbers, or timing. The Help Center explains how to get started.